**Seeing the remaining monthly spend limit before a review in Claude Code**

On Team and Enterprise plans, a Claude Code user whose remaining monthly spend limit is smaller than the usual cost of a review is told how much is left. This improvement shipped in Claude Code 2.1.330 on November 20, 2026, and the figure appears in the cost confirmation of the `/ultrareview` command.